**Setting `forced_tool_choice_supported` to `false`**

`forced_tool_choice_supported` states whether a model accepts a request that obliges it to call one particular tool. The field lives in a `models.settings` entry, the per-model catalog configuration of a self-hosted Claude Managed Agents server. With `false`, the server never forces a tool on that model. The reach of the field is narrow, since the server issues forced-tool requests for just one purpose: running a `web_search` or `web_fetch` call.